**`added_as_context` on text blocks**

`added_as_context` is a boolean on `text` blocks in a Compliance API remote session transcript. True means the server recognized the block, by its exact wording, as a note that a Claude app adds to a user's message for the assistant, and withheld it, leaving `text` empty. The match is on wording alone, so it does not prove an app wrote the block. False does not mean the user typed the text, since other added text is exported in full. Assistant messages always have false.

```json
{"type": "text", "text": "", "added_as_context": true}
```